**Merged a fix to our plugin repo. Can CI kick off the marketplace sync through the API?**

No. The Plugins API cannot start a synchronization for a marketplace that is synchronized from Git. In that kind of marketplace, you produce a new plugin version by changing the files in the repository, which your merge already did. The next synchronization then stores the new version.

If you don't want to wait for it, ask someone who manages the marketplace. That person can start a synchronization in claude.ai. Your CI job can handle the repository change, but it has no Plugins API request for triggering the sync.